**Q: New associate here, short on time. How long is the firm-associate part of the litigation-legal setup interview, and what do I need to know going in?**

The firm-associate path of the `/cold-start-interview` skill in Anthropic's claude-for-legal litigation-legal plugin has four parts with time estimates: Part A, the matter (2 min); Part B, the theory (3–4 min); Part C, seed documents (3–4 min); and Part D, document review setup (1–2 min). For Part A, have the matter name, client, case number and court; your side (plaintiff or defendant); the partner and senior associate; the stage (pleadings, discovery, summary judgment or trial prep); and upcoming key dates. The partner and senior associate question is skipped for solo or small practices without hierarchy.